# A mentoring conversation about a "revoked" customer token

Two engineers were reviewing a failure in an app that uses linked billing, the Claude API beta in which a customer's Claude organization pays for an app's requests. The request had been authenticated with the customer's OAuth access token.

**Junior:** It's a 401 `authentication_error`, and `error.message` says the token was revoked. Did the customer disconnect us?

**Senior:** That word can't settle it. A customer's token stops working in three ways: it expires, a refresh replaces it, or it's revoked. Refreshing also revokes the earlier token. If one of our workers refreshed while another held the old token, we could see this message with the connection intact.

**Junior:** By connection, you mean the record tying their Claude organization to our user profile for them?

**Senior:** Yes. Start by sending the request again with their newest access token. Otherwise, refresh the OAuth tokens.

**Junior:** When would we ask them to link again?

**Senior:** In only three situations: their profile shows as **Unlinked**, we hold no refresh token for them, or the refresh comes back with `invalid_grant`.

**Junior:** If a connection had really ended, wouldn't there be a distinct error to watch for?

**Senior:** There's no single one. After the end, each request with that token can get this 401 or a 403 `user_profile_billing_not_authorized`, and the order isn't fixed. You might see a 403, then a 401, then another 403. So an ended connection can produce a 401, and so can a healthy one with a stale token.